**Environment variable or AWS profile: which region wins in Python?**

Say `AWS_REGION` holds `us-east-1` while your AWS profile in `~/.aws/config` holds `us-west-2`. Python requests to Claude on Amazon Bedrock go to `us-east-1`, since Anthropic's Python SDK reads `AWS_REGION` / `AWS_DEFAULT_REGION` ahead of the boto3 session or profile region. Had neither place offered a value, the SDK would raise `ValueError`. The lookup runs only when code names no region, which you can do like this:

```python
from anthropic import AnthropicBedrock

client = AnthropicBedrock(aws_region="us-west-2")
```

Along with `aws_access_key`, `aws_secret_key` and `aws_session_token` (for temporary credentials), the `AnthropicBedrock` constructor takes this setting as `aws_region`.